**`code-reviewer`: purpose and confidence filter**

`code-reviewer` is the agent in Anthropic's Feature Development Plugin that reviews code for bugs, quality issues and project conventions. Its focus areas are compliance with project guidelines (CLAUDE.md), bug detection, code quality issues, and confidence-based filtering. According to the plugin's README, that filter "only reports high-confidence issues ≥80". The agent runs automatically in Phase 6 of the `/feature-dev` workflow and can be invoked manually after writing code.